`.optional()` on a Zod field makes a custom tool parameter optional in the TypeScript Claude Agent SDK. TypeScript tools declare their input schema with Zod, and a field marked this way can be omitted by Claude when it calls the tool. The handler, the async function that runs on each call, then supplies the default. Here `hours` is an integer from 1 to 24 that falls back to 12:

```typescript
// In the input schema
hours: z.number().int().min(1).max(24).optional().describe("How many hours of forecast to return")

// In the handler
const hours = args.hours ?? 12;
```